Polling only after a session run has begun is possible with self-hosted Claude Managed Agents sandboxes (beta), as long as Anthropic can reach a webhook endpoint of yours. A handler stays dormant until the `session.status_run_started` event arrives, then wakes and starts polling, which spares you a poller that runs with nothing to do. Workers built this way are called webhook-triggered.